The developer of a gardening advice app has been saving full copies of every prompt and comparing them by hand to explain prompt cache misses. On learning that the Claude API can do the comparison, the developer assumes it works the same way, by keeping whole prompts.

Cache diagnostics works differently. Prompts and Claude's outputs are not stored. For each request that includes the `diagnostics` object, the API retains a fingerprint made of cryptographic hashes and token-count estimates, never raw prompt content. The fingerprint is kept briefly so that the next request can be compared against it, is scoped to the developer's organization and workspace, and is used for no other purpose.

For zero data retention (ZDR), the feature's eligibility is qualified, and restrictions apply to Covered Models.